**Why an input CSV shows up among a Managed Agents session's files**

A developer who lists files after a Claude Managed Agents run may expect only what the agent wrote, yet the uploaded dataset mounted into the session appears too. The Claude Cookbook data analyst example from April 8, 2026 printed `report.html 53728` and `sales_data.csv 2833` from the same listing. Inputs and outputs arrive mixed, so the right entry is found by matching on `filename`. The Python call that produces this combined list uses the beta Files API and passes the Managed Agents beta header, which `scope_id` requires:

```python
outputs = client.beta.files.list(scope_id=session.id, betas=["managed-agents-2026-04-01"])
report = next((f for f in outputs.data if f.filename == "report.html"), None)
```